**Q: Someone installed my Claude Code plugin but never created the settings file. What should my script do in that case?**

Fall back to sensible defaults. That is a best practice in the plugin-settings skill of the plugin-dev plugin (anthropics/claude-plugins-official). The script tests whether the settings file exists, where `$STATE_FILE` is a path like `.claude/my-plugin.local.md`. When the file is missing, the script assigns built-in values; when the file is present, it reads the values from it:

```bash
if [[ ! -f "$STATE_FILE" ]]; then
  # Use defaults
  ENABLED=true
  MODE=standard
else
  # Read from file
  # ...
fi
```

In the skill's example, an unconfigured project ends up with the plugin enabled and in `standard` mode.